**Release checklist: shipping an interleaved tool agent to more than one platform**

Run through these items before deploying a Claude agent that uses extended thinking (the deprecated mode with thinking type `"enabled"` and a `budget_tokens` value) and is meant to think between tool calls, which is known as interleaving.

1. **The beta is present.** Extended thinking interleaves only when the request sends `interleaved-thinking-2025-05-14`. Models that reject `"enabled"` need no beta, because their adaptive thinking interleaves without one and the beta does nothing there.

2. **The `bedrock-runtime` path puts it in the body.** On Amazon Bedrock (`bedrock-runtime`), the value belongs in the request body's `anthropic_beta` array:

```json
"anthropic_beta": ["interleaved-thinking-2025-05-14"]
```

3. **Per-model switches are removed where they aren't needed.** Five platforms take the beta for any model and ignore it where it has no effect: the Claude API, Amazon Bedrock (`bedrock-mantle`), Claude Platform on AWS, Claude Models on Google Cloud (Anthropic managed) and Claude Models on Google Cloud (Google managed). An accepted request on these platforms therefore doesn't prove that the model interleaves.

4. **The budget clears the floor.** Any `budget_tokens` value under 1,024 gets a 400 error.

5. **The budget respects the right ceiling.** A request without interleaving gets a 400 error when the budget equals or exceeds `max_tokens`. A request with interleaving gets one when the budget is larger than the model's context window.

6. **No warm-up call uses extended thinking.** Cache pre-warming isn't possible in this mode, since `max_tokens: 0` returns a 400 error. Remove such a call from any startup routine that has extended thinking on.